`GET /v1/memory_stores/{memory_store_id}/memory_versions` is the List Memory Versions endpoint in Anthropic's beta API. It lists the memory versions that belong to one memory store, and the `{memory_store_id}` segment of the path names that store. A memory version is the record of one change made to a memory.

```
GET /v1/memory_stores/{memory_store_id}/memory_versions
```